An investment team that wants every member analyzing from the same shared data can host its own signals on Omega Point, next to the data from the company's partner ecosystem. Three kinds of signal are named in Omega Point's Claude marketplace listing: proprietary quant scores, per-security exposures and custom classifications. Omega Point hosts these user-supplied signals as what it calls content sets.